**If management review keeps turning up big adjustments, the fix is a longer management review, isn't it?**

According to the close-management skill in Anthropic's finance plugin, the fix comes earlier in the close. When large adjustments are found during management review, the skill's solution is to improve the preliminary review process and empower the team to catch issues sooner. It takes a similarly early approach to missing supporting documents. The skill names the root cause as scrambling for documentation at close, and its remedy is to maintain documentation throughout the month. The skill notes that it does not provide financial advice and that qualified financial professionals should review all close activities.